**Writing a `query` for Sentry issues**

Filtering Sentry issues by state uses `is:` with `unresolved`, `resolved`, `ignored`, `assigned`, `unassigned` or `for_review`. Severity uses `level:` with `error`, `warning` or `info`; ownership uses `assigned:` with `me`, `user@x` or `team:slug`. Releases match on `release:<version>` or `release:latest`, and environments on `environment:<env>`. Time and frequency terms look like this:

```
firstSeen:>2024-01-01
lastSeen:-24h
age:-24h
timesSeen:>100
```

Tags are tested with `has:<tag>`, `!has:<tag>` or any `tagKey:tagValue`, while free text does a message search. The `sentry-api` skill reference in Anthropic's claude-tag-plugins repository calls this the issue search grammar, identical to the UI's.